The Zoom Plugin, a Zoom developer plugin in the anthropics/knowledge-work-plugins repository, gives two roles to the contents of its `skills/` directory. Workflow skills, such as `skills/start/SKILL.md` or `skills/debug-zoom/SKILL.md`, are what its `AGENTS.md` calls "the front door." The product-specific folders in that same directory are supporting references.